Public reachability of SPIRE's OIDC Discovery Provider decides how to register it as a federation issuer for the Claude API. A provider that Anthropic cannot reach from the public internet has its signing keys supplied by the operator, who must update them at every SPIRE key rotation; that is `"jwks": {"type": "inline", "keys": [...]}`. A reachable provider lets Anthropic read `/.well-known/openid-configuration` under `issuer_url` and follow `jwks_uri` to the trust domain's keys on its own; that is `"jwks": {"type": "discovery"}`.